`claude-sonnet-4-20250514` and `claude-opus-4-20250514` are the IDs of Claude Sonnet 4 and Claude Opus 4, both retired on June 15, 2026. From then on, every Claude API request to either model returned an error. Anthropic recommended Claude Sonnet 4.6 for Claude Sonnet 4 users and Claude Opus 4.8 for Claude Opus 4 users. Researchers could request ongoing access through the External Researcher Access Program.